**`image.tag`, `image.reference`, and `image.references` during an upgrade**

`image.tag`, `image.reference`, and `image.references` are settings that can appear in the Helm values files of self-hosted Claude Managed Agents on Kubernetes. When you upgrade, check each server and sandbox values file that you copied to the new archive. Wherever one of the three is set, point it to the new release's images. If it's left unchanged, the old images keep running even if Helm reports success.